**Q: I administer our build server and can already `ssh` into it fine. Is there anything about the SSH setup itself I should check before pointing Claude Desktop at it?**

Two things go beyond a working login. First, the SSH server on the remote machine must have SFTP enabled. Second, the shell that is set for your account on that machine has to run commands sent over SSH. Both are requirements for an SSH session, the Claude Desktop feature that runs Claude Code on a remote machine while you work on your own computer. Before adding the connection in Claude Desktop, confirm that SFTP is enabled on the server and that your account's shell runs the commands that arrive over SSH.